**Q: Exact names of the batch reporting tools in the Eulerian MCP for Claude?**

A: The Claude marketplace listing for Eulerian Marketing Platform, the MCP integration that connects Claude to a Eulerian Technologies account, includes these batch reporting tools:

- `flat_aggregate_batch_reporting`
- `dimensions_batch_reporting`
- `kinds_batch_reporting`
- `mcp_analytics_batch_reporting`

Each of the four ends in `_batch_reporting`, and only the last one carries the `mcp_analytics_` prefix. The same tool list also contains `mcp_analytics_autoreport`, `getallowedwebsite_account` and `eulerian_tool_invoke`. Among the integration's stated reporting abilities are querying batch analytics data across any dimension or metric, running flat aggregate reports and scheduling automated reports.